A 1,862-row CSV pasted into a prompt came to about 91,000 input tokens per request in Anthropic's measurement. Asked 25 aggregate questions that way, Claude Sonnet 5 got 7 right, and the run cost $5.01. A second approach answered all 25 correctly for $0.40, roughly a twelfth as much. Both runs went without prompt caching, and results on Claude Opus 5 showed the same pattern. The cheaper method uploaded the table with the Files API and had the model query it using code execution.